A contractor writing a sync script doesn't know when to stop fetching Workspaces. His loop keeps requesting until it receives an empty list, which always costs one wasted call.

The response of the Claude API's List Workspaces endpoint, `GET /v1/organizations/workspaces`, already tells him. It has four top-level fields:

- `data`, an array of Workspace objects
- `first_id`, the first ID in `data`
- `last_id`, the last ID in `data`
- `has_more`, a boolean that indicates whether more results exist in the requested page direction

His loop should process `data`, then read `has_more`. When it is `true`, the script sends another request with `after_id` set to `last_id`. When it is `false`, the script has reached the end. Because `has_more` follows the requested direction, it describes later results when paging with `after_id` and earlier results when paging with `before_id`.